# Forum thread: "Can I swap advisor models after an error?"

**Question.** My Messages API agent uses the beta advisor tool (`advisor_20260301`), where the executor model gets strategic guidance from an advisor model. I have seen three error codes in `advisor_tool_result` blocks: `model_not_found`, `unavailable` and `too_many_requests`. My histories contain thinking blocks. Can I just point the tool at another model and continue?

**Accepted answer.** Separate the three codes first. `model_not_found` says that the advisor model you configured is not available. `unavailable` is the residual category for failures with no more specific code, so it tells you less than its name suggests. `too_many_requests` means the advisor was rate-limited, and that limit is the per-model bucket shared with any direct calls you make to the same model. A rate limit on your executor looks different: the entire request fails with HTTP 429.

The swap itself has a side effect. Changing the tool's `model` is an edit to `tools`. So is changing `max_uses`, `max_tokens` or `caching`, and so is removing the tool. Any such edit invalidates the thinking blocks already in your history, and an executor model that runs the prefix check can cause the request to get a 400 error.

The way through is to set `thinking.block_binding.prefix_mismatch_behavior` to `"drop_block"`, which makes the API drop the affected thinking blocks. The setting is in beta, so send `thinking-binding-controls-2026-08-01` alongside `advisor-tool-2026-03-01`.

**Follow-up.** Only on the request where I change the model?

**Reply.** On that request and on every later one in the conversation. Also confirm that the new advisor forms a valid pair with your executor, and handle both result variants, since some advisor models return plaintext `advisor_result` and others return encrypted `advisor_redacted_result`.